A CFO learns that her ledger has one inventory account per coin while Tres Finance is set to track holdings wallet by wallet. The two disagree, and she must choose a fix. The tres-erp-rule-suggestions skill in the TRES Finance plugin tells Claude to present three options when the chart of accounts (CoA) structure conflicts with the cost basis mode. The first keeps the current mode and uses non-standard conditions, which works but is misaligned. The second keeps the current mode and creates new matching accounts, which is standard but requires CoA changes. The third changes the cost basis strategy to match the existing CoA, which the skill describes as the cleanest alignment, with no CoA changes. Claude then stops and confirms the inventory strategy with her before going further.